**What does a turn cap with a final warning look like in Python for a Claude API agent loop?**

The Claude Cookbook's latency optimization guide uses this pattern in its example desk agent:

```python
while len(calls) < desk_agent.TURN_CAP:
    ...
    if len(calls) == desk_agent.TURN_CAP - 1:
        results = [f"{r}\n\n{desk_agent.TURN_CAP_MESSAGE}" for r in results]
```

`TURN_CAP` is 16, so the `while` condition stops the loop at 16 model calls. After the 15th call, the `if` branch appends `TURN_CAP_MESSAGE` to each item in `results`, telling the model that its next call is its last. Both constants belong to the example's own `desk_agent` code. Without the message, the cap would end the task mid-lookup with no answer; with it, the model spends its last call recording its best answer.